**`tunnel.connectTokenSecret` when you remain on chart 2**

`tunnel.connectTokenSecret` must stay out of your Helm values if you keep an MCP tunnel on chart 2. The choice arises when setup in Claude Enterprise reports `this release runs chart 2.x, and this is chart 3.x`. To remain on chart 2, also use the chart address that contains `mcp-tunnel`, whatever your install is called. To move to chart 3, which has `tunnel` in its address, follow the upgrade from research preview with a new `values.yaml`.